**Two reasons a pre-request estimate can differ from the bill**

An 8,000-token prompt is estimated at $0.032 on `claude-opus-5-6`: 8,000 times $0.000004, the per-token form of $4 per 1M input tokens. The final Claude API charge can differ because the reply's output tokens are excluded, or because the model changed while the multiplier did not; `claude-sonnet-5-6` input is $2.00 per 1M. The token figure is `input_tokens` from the Python SDK's `count_tokens`.

```python
count = client.messages.count_tokens(
    model="claude-opus-5-6", messages=messages, system=system
)
input_cost = count.input_tokens * 0.000004  # input only
```